A Bedrock streaming loop may see fewer events after the Anthropic Python SDK is upgraded from `0.x` to v1. The cause is a change in how the SDK handles events from the Amazon Bedrock API: unknown ones are now dropped, where earlier releases passed all of them through. Just one case is known to be hit by this, the event named `amazon-bedrock-invocationMetrics`. Developers whose code depended on that event should report their use of it by opening an issue with the SDK's maintainers.